A platform that wants to inspect Anthropic's access to a customer's Amazon S3 bucket under Claude Platform's Enterprise Frontier Safeguards (EFS) can read the published copy of the CloudFormation template. That copy is not for deployment: the only file the customer should run is the one from the **Connect storage** dialog box. Access is divided among seven IAM roles, one for each purpose. Their names start with `anthropic-efs-${RoleDigest}-`, with `${RoleDigest}` filled in by the template, and end in `ingest`, `read`, `maintenance`, `media-erasure`, `verify`, `transcripts` or `review`.